**Isn't grading by hand always the inferior option? A model judge can cover far more of my Claude app's eval cases.**

More cases doesn't always mean more signal. Some outputs resist even a rubric; "does this legal brief demonstrate sound reasoning?" is that kind of question. For those, a handful of human-graded examples may be worth more than a hundred model-graded ones.

The method is a human spot-check: curate a small subset of cases and have someone who can judge the work grade them by hand. It comes with a real cost, which is that it limits how often the eval can run. Be explicit about that limit when you plan when and how the eval will be used.